A developer building a tutoring app for high school math hears the same complaint from teachers: students see a correct result but have no idea how the assistant got there. Her first workaround was a second request asking Claude to explain itself after the fact, which doubled the number of calls.

Streaming thinking summaries on the Claude API fits this goal. Thinking is the reasoning Claude can do before it answers. With this feature, the application shows a summary of that thinking as it arrives and then shows the answer, so people can see how Claude reached its conclusion.

She opens a stream with the Python SDK's `client.messages.stream` and passes `thinking={"type": "adaptive", "display": "summarized"}`. Her loop sends `thinking_delta` events to a "How I worked it out" panel and `text_delta` events to the answer area below it.